Attendees who spoke either Japanese or English could follow talks in the other language through live simultaneous interpretation, offered both ways for the whole event. English was the main language of the sessions, with a portion in Japanese flagged on the agenda, and English was the language used for office hours. These were the language arrangements at Code w/ Claude 2026 Tokyo.